An operations lead at a regional bank has watched her team spend months planning an AI project without shipping anything. She wants to know what other firms have used agents for and what she would need to start. The closing chapter, "Getting started," of Anthropic's financial services guide to building autonomous AI agents speaks to both questions. It says the guide showed teams using AI agents to automate painful workflows, delight customers and stay ahead of compliance requirements. It also claims that Claude's intelligence combined with AWS's infrastructure gives financial services teams everything they need to do the same. For next steps, the chapter directs readers to sales@anthropic.com or AWS Financial Services, and lists resources including docs.anthropic.com, Anthropic Academy at academy.anthropic.com, and Amazon Bedrock deployment guides at docs.aws.amazon.com/bedrock/.